**Disconnect on the Microsoft 365 connector**

**Disconnect** deletes the stored tokens of the Claude for Government Microsoft 365 connector from the member's device. Until then, Claude Desktop keeps those sign-in tokens encrypted on the device, and they persist across restarts, so members aren't asked to sign in each session. One thing survives on the brokered sign-in path, where sign-in uses the operating system's account picker: the device's work or school account is managed by the operating system and remains in place. Selecting **Connect** again shows the account picker.